A data journalist uses the Anthropic CLI (`ant`) to have Claude retrieve public budget pages from city websites. Some of the pages are enormous, and his script lumps every failed retrieval into one generic "could not load" bucket. He wants to separate the oversized pages from other failures.

The web fetch tool, which lets Claude retrieve content from the web, has an error code for that case. Version 1.32.0 of `ant`, released on 2026-09-10, added the `content_too_large` error code for the `web_fetch` tool. His script can look for that code and put those pages on their own list. Five days later, version 1.33.0 (2026-09-15) added `url_sources` to the web fetch tool. The error code needs 1.32.0 or later, and updating to 1.33.0 or later gives him both additions.